Every time Aisha adjusts the prompt for her recipe-conversion feature, she loses an afternoon checking Claude's answers by eye. Writing the test questions took her two days, once. Checking has now taken far longer in total.

The Claude Cookbook recipe "Building evals" (March 3, 2024) explains this pattern. An eval has two expensive activities. Writing the questions and golden answers (the references that outputs are compared against) is typically a one-time fixed cost, since they very rarely need rewriting. Grading is paid again on every re-run, in perpetuity, and an eval will likely be re-run a lot.

For that reason the recipe puts quick, cheap grading at the center of eval design choices. Aisha should look for ways to reshape her questions so that code can score them, for example by asking for a single quantity that is checked by exact match.